**What is the Common Room listing in the Claude marketplace?**

Common Room appears in the Claude marketplace as a connector plugin, and its tagline is "Your GTM Copilot". The listing describes its purpose in one line: "Embed complete buyer intelligence directly within Claude, and act on it." That sentence has two halves. One is information about buyers, such as accounts, contacts, buying signals and activity history, brought into the conversation with Claude. The other is action, such as enrolling contacts in sequences or exporting them to a CRM. The description is Common Room's own account of the product, and the listing page offers an "Add to Claude" link.